# How to Fetch a Filtered, Capped List of Skills in Terraform

These steps use the `anthropic_beta_skills` data source from the Anthropic Terraform provider to retrieve only the skills a configuration needs. The provider is in public beta, and breaking changes may require updates to the code shown here.

**1. Declare the provider.** Use its official address, `anthropics/anthropic`, and run `terraform init` to install it from the Terraform Registry.

```hcl
terraform {
  required_providers {
    anthropic = {
      source = "anthropics/anthropic"
    }
  }
}
```

**2. Decide which arguments you need.** The data source takes `betas` (List of String), `max_items` (Number) and `source` (String). Each is optional, and this example sets two of them.

**3. Filter by origin.** Setting `source` restricts the results to one kind of skill. The value `"custom"` returns only skills that users created, while `"anthropic"` returns only skills that Anthropic created.

**4. Cap the count.** The `max_items` argument is the largest number of items the data source will fetch. Leaving it unset fetches everything, and so does setting it to 0, which means 0 does not produce an empty list.

```hcl
data "anthropic_beta_skills" "mine" {
  source    = "custom"
  max_items = 20
}
```

**5. Read the results.** The skills come back in `items`, a read-only list of objects. This output exposes the list, which here holds at most 20 user-created skills:

```hcl
output "my_skills" {
  value = data.anthropic_beta_skills.mine.items
}
```